An analyst at a large retailer has been asked to report on how the company's listed Claude integration is performing. She is an ordinary member of the company's Enterprise plan, and she neither knows where the figures are nor has permission to see them.

The figures are in Claude's connector dashboard, announced in public beta on June 8, 2026, and found on the Submissions page. Using it requires Admin or Owner access on a Team or Enterprise plan, which the analyst lacks. Her plan offers another route: Enterprise Owners can delegate access with a custom role. She can ask an Owner at the retailer to grant her access that way, then open the Submissions page to see the published connector's adoption, errors and latency. The announcement describes this delegation for Enterprise Owners specifically.